A chess coaching platform's checker has a single function that validates signed summaries of Anthropic's access log, and the developer must decide whether it needs a "fresh or stored" argument.

It does, because the Access Transparency transparency log (beta, Compliance API) applies different rules to these summaries, called checkpoints, depending on their age.

A newly fetched checkpoint needs a valid signature from every required key. Required keys are those that Anthropic's Published key fingerprints table lists as signing on the fetch date, leaving out unsupported algorithms and, before February 12, 2027, the ML-DSA-65 key. On a planned rotation's switch date, the old or new ECDSA key is required, whichever the checkpoint names. If no key ends up required, the checkpoint is rejected.

A checkpoint saved on an earlier run needs only one valid signature, from a key that was signing when it was saved.